`ZoomMtg.preLoadWasm()` and `ZoomMtg.prepareWebSDK()` should be called early in a Zoom Meeting SDK Web app, before the user clicks join, because not preloading WebAssembly (WASM) is one cause of slow join time. The troubleshooting guide in the partner-built Zoom plugin (anthropics/knowledge-work-plugins) lists two more causes. Network latency is addressed with the China CDN for China users or by self-hosting assets with `assetPath`. A large bundle is addressed with code splitting and lazy loading of the SDK.

```javascript
// Call early, before user clicks join
ZoomMtg.preLoadWasm();
ZoomMtg.prepareWebSDK();
```